**Seeing the current model list in Claude Tag**

*Q: I use Claude Tag in Slack daily and want to see my model options before switching. Is there a special command or a settings page I have to dig up?*

You don't need either one. Ask Claude in the Slack thread in plain language, as you would with any other request:

```text
@Claude what models can I use here?
```

Claude answers with the current list, which is already limited to the models your organization allows. From there you can tell Claude in your own words which model to switch to. A switch requested in a thread changes the model for that thread only. Model choice comes with Claude Tag on Team and Enterprise plans and isn't available on individual plans or third-party deployments.